**Reusing your everyday browser profile for an agent**

Pointing an agent at the profile you browse with daily brings along every account still signed in there. Script running in one of those pages holds the page's own cookies, storage, and sessions. For the Claude SDK's beta browser toolset, in Python or TypeScript, start from a new profile, keep credentials out of the environment, and exclude any account whose data or actions shouldn't go to Claude. The toolset member that executes script with such page-level authority is `javascript_exec`.